Included with the Claude plugin Beauty Salon CRM by MakeBox, salon-front-desk is described as a front desk manager for a hair, nail, lash or barber salon. Its duties include bookings and free times, missed visits, and clients who are due for a visit. It also handles reviews, offers and posts, as well as the first days with a new salon.